Several of Gareth's internal Python services call Claude, and as platform administrator he wants each one to identify itself in its requests. He also needs to hand each agent a few variables without editing the host's shell profile.

The `env` field of `ClaudeAgentOptions` in the Python Agent SDK does both. It is a `dict[str, str]`, default `{}`, merged on top of the inherited process environment, so Gareth lists only what he adds or changes. Setting `CLAUDE_AGENT_SDK_CLIENT_APP` identifies the app in the User-Agent header.

```python
from claude_agent_sdk import ClaudeAgentOptions

options = ClaudeAgentOptions(
    env={"CLAUDE_AGENT_SDK_CLIENT_APP": "inventory-sync"},
)
```

These values are not always final: a settings file's `env` block can override them. If a variable doesn't take effect, Gareth looks at the settings files in play and at the `setting_sources` option.